**Which Anthropic SDK settings now produce a bearer token?**

*Surely only auth tokens go in `Authorization`, and an API key passed to the constructor stays in `X-Api-Key`?*

That held before the upgrade. In the Anthropic SDKs for Claude API version `2026-10-21`, a key goes out as `Authorization: Bearer <key>` whether it comes from the `ANTHROPIC_API_KEY` environment variable or from the client's key option:

- Python and Ruby: `api_key`
- TypeScript, Java, and PHP: `apiKey`
- C#: `ApiKey`
- Go: `option.WithAPIKey`

Java's `anthropic.apiKey` system property is covered too. The header is the same one that the auth token option has been using, which is `auth_token` in Python and Ruby, `authToken` in TypeScript, Java, and PHP, and `AuthToken` in C#. Foundry clients differ and send their key as `x-api-key`.